Scripts for UGC video ads, where UGC stands for user-generated content, are one piece of ad creative that a plugin in the Claude marketplace says it produces. Static and carousel ad concepts are a second piece, and written elements are a third: headlines, hooks, and calls to action (CTAs). The marketplace listing that names all of these tasks is the one for Ads Creation & Copy - Automations.app.